A chess coaching service reviews games move by move in long C# sessions with `claude-opus-5-6`. Compaction, the Claude API's beta context-management edit (flag `compact-2026-01-12`), is enabled. After each reply, the developer's helper joins the visible text into one string and stores that as the coach's turn.

That helper discards everything that is not text, including the reply's thinking blocks and compaction blocks. With the Anthropic C# SDK, the way to continue the conversation is to append the entire beta reply as a single assistant turn, wrapping the JSON of each block:

```csharp
using System.Linq;
using Anthropic.Models.Beta.Messages;

BetaMessage resp = await client.Beta.Messages.Create(betaParams);

messages.Add(new BetaAssistantMessageParam { Content = resp.Content.Select(b => new BetaContentBlockParam(b.Json)).ToList() });
```

Because every block is rebuilt from its own `Json`, thinking and compaction blocks reach the next request intact. The `using System.Linq;` line supplies `Select` and `ToList`.